**Q: I'm new here. I saved a Claude Code workflow and opened the file in `.claude/workflows/`. What am I looking at, and what do these functions do?**

The saved file of a dynamic workflow has two parts: a `meta` block at the top, then a script body that orchestrates subagents, the workers that carry out individual tasks. The body is plain JavaScript, and you can use `await` at the top level. Three functions start the agents:

- `agent()` spawns a single subagent.
- `pipeline()` runs one subagent for each item in a list.
- `parallel()` runs a set of agent tasks at the same time and waits until all of them finish.

So a list of files to check one by one suits `pipeline()`, while a set of tasks you want to await together suits `parallel()`.